The spring sale at a garden-supply web store ended 20 days ago, and the winter clearance ended about two months before that. Today the store's engineer plans to start automated reviews of the shopping agents that run on self-hosted Claude Managed Agents. She would like to know which of the two busy periods the opening pass will reach.

Risk detection is the feature in question, and its first check reviews sessions from the last 28 days. Sessions from the final days of the spring sale sit inside that window. The winter clearance sessions are older than 28 days and fall outside it.

This matters for cost too: each review calls Claude Haiku 5.5, billed by the server's inference provider, and the first check spans four weeks of sessions. Later checks run daily and cover new and changed sessions since the last check.